Five rules govern any skill generated from a user's PowerPoint template in Anthropic's anthropics/financial-services repository. First, the template file goes in `assets/`. Second, SKILL.md stands on its own. Third, bullets are never typed by hand. Fourth, existing slides are removed before new ones are added. Fifth, placeholders are documented by their `idx`. These requirements close the instructions of the ppt-template-creator skill in the financial-analysis plugin.